A procurement lead preparing a renewal discussion wants eighteen months of Claude activity in one table, and asks a developer to fetch it with a single call.

One call cannot cover that span. The Get Activity Summaries endpoint (`GET /v1/organizations/analytics/summaries`), in the Claude API's beta organization analytics, accepts a range from `starting_date` to `ending_date` of at most 366 days. With one entry per day, a response holds at most 366 entries.

The developer splits the period into two requests, each within 366 days. Since `starting_date` is inclusive and `ending_date` is exclusive, using the first request's `ending_date` as the second request's `starting_date` joins them with no gap or duplicate day. No range can start before 2026-01-01. The organization must be on a Claude Enterprise plan, and the API key needs the `read:analytics` scope.